A jump from a medium shot to a close-up at the first frame of a new segment makes a cut read as cinematography once Seedance 2.0 reference-to-video segments are joined end to end, provided the change in framing is meaningful. By contrast, the micro-movement filling each segment's 4-15 seconds is only decoration and plays no defining part in the cut. The QuickDesign skill makes this argument in its reference file `first-frame-not-camera-motion.md`, found in anthropics/claude-plugins-community.